The legal-clinic cold-start-interview skill in Anthropic's claude-for-legal repository closes its list of steps with a confirmation and an offer. When Claude writes the law school clinic's context file, CLAUDE.md, the skill tells it to show the supervision choice and the practice-area templates so the professor can confirm them. After that, Claude is to offer a preview of `/legal-clinic:ramp`, the command students run to onboard.